**The `spend_summary` object**

`spend_summary` is the member's effective-limit report row in the response of the Claude API's Approve Spend Limit Increase Request endpoint. Its fields are `actor`, `amount`, `auto_raise`, `currency`, `period`, `period_to_date_spend`, `scope`, `source` and `spend_limit_id`. `period_to_date_spend` is a string in minor units (cents for USD) and may be fractional, up to three decimal places, as in `"12050.5"`, because metered usage is not rounded to whole cents. It reads `"0"` when the spend reading is temporarily unavailable.